The folder your shell is in when you launch Claude Code's session dashboard sets where newly dispatched background sessions work, unless you point them somewhere else. A background session is a full Claude Code conversation that keeps running without a terminal attached. The dashboard with this launch-directory default is agent view, a research preview feature started from the shell:

```bash
claude agents
```